**Claude Tag Bundles: API versus claude.ai**

A Claude Tag Bundle, the named set of access that Claude can use in a Slack channel or workspace, has two places where it can be created and edited: claude.ai and the beta Claude Tag organization API. Two operations are narrower. Changing the Bundle's connectors and deleting the Bundle are possible only in claude.ai. In addition, some Bundles are managed in claude.ai, and an API update of one returns 400.